"I want every grading job launched in its own fresh sandbox," says the developer of a coding bootcamp's auto-grader, "but I don't want to write queue polling." With a self-hosted environment in Claude Managed Agents (beta), the SDK work poller fits. It polls the work queue and hands over each claimed session, and her code decides the rest, such as starting a sandbox instead of running tools in process. It is `work.poller()` in Python, `new WorkPoller()` in TypeScript, and `environments.NewWorkPoller()` in Go.

If a later step has already claimed the work and only needs tools executed, a different helper applies. Python's `client.beta.sessions.events.tool_runner()` runs the tool calls of one session, given its session ID and a tool list. TypeScript calls it `client.beta.sessions.events.toolRunner()`, and Go calls it `client.Beta.Sessions.Events.NewToolRunner()`.